**I added code execution to my Claude API request. Do I also need to define tools so Claude can run shell commands and edit files in the sandbox?**

No extra definitions are needed. The code execution tool is the server-side tool that runs code in a sandboxed container, and this one entry in `tools` is enough:

```json
{
  "type": "code_execution_20260120",
  "name": "code_execution"
}
```

Once it is declared, Claude automatically gains access to two capabilities. `bash_code_execution` runs shell commands, and `text_editor_code_execution` creates, views and edits files. A task such as writing a Python script to a file and then running it from the shell is covered by these two together.